`--confine-repo-settings <mode>` (variable `SELF_HOSTED_RUNNER_CONFINE_REPO_SETTINGS`) sets the mode of a guard in the Claude Code self-hosted runner. The guard flags a session when the repository's committed settings try to grant read or write access outside that session's workspace, set environment variables, or override the operator's sandbox or hooks posture, as `sandbox.enabled: false` and `disableAllHooks` do. There are three modes:

- `warn`, the default, logs the violation and starts the session anyway.
- `enforce` refuses the session.
- `off` disables the scan.

Self-hosted environments are in public beta on Team and Enterprise plans.